The plan sign-off in the `/claude-api hillclimb` workflow is the minimum approval that the developer gives before the improvement loop starts. That loop changes a Claude-powered app and re-runs a fixed eval in rounds. What to change, how many rounds to run and when to stop are the developer's decisions, so the workflow asks about them instead of assuming, and it proposes a concrete default with each question.